On a film set, a continuity assistant holds the shooting script between setups that last around 45 minutes. Its developer sends small background calls to keep the script cheap to reuse, and the logs show a few being turned away for coming at a busy moment. Her code simply waits for the next scheduled one.

These are keep-alive requests for the Claude API's 5-minute prompt cache, sent with `max_tokens: 0` on an unchanged prefix. In Anthropic's Claude Fable 5.1 test with 45-minute pauses on August 26, 2026, three sessions sent each keep-alive request once, lost some to rate-limit refusals, and were excluded from the mean.

The reported $0.71 USD per 5-issue session came from six other sessions, which resent any refused keep-alive request within two seconds. Her client should copy that quick resend, or use the 1-hour cache, which cost $0.59 USD in that test.